TAMKO Building Products, an asphalt shingle manufacturer that uses Claude, gave AI real owners in the same way it would for any other operational priority, according to Chairman and CEO David Humphreys. An AI Architect inside IT builds and secures the connections to TAMKO's systems. An executive steering committee meets monthly to make sure the company spends first on the work with the biggest payback.